Agent Proxy is where the token exchange happens for a Claude Tag Google Cloud connection. The exchange trades Claude's short-lived identity token for a Google credential, and it includes acting as the service account when the connection names one. Because this takes place inside Agent Proxy, neither the **Block requests that mint new credentials** checkbox nor the connection's allowed hosts affect it.